A market-research app lets analysts adjust how much a long investigation may spend. An analyst types 5, meaning five dollars, and the developer has to decide what to send and whether lowering the limit is allowed at all.

Session budgets in Claude Managed Agents (beta) express their amount in cents, so "500" is $5. The app has to convert dollars before setting `max_list_cost`, the cap on a session's list cost.

A replacement cap can move in either direction, higher or lower than the current one. The constraint is that it must be strictly greater than the list cost the session has consumed so far. Suppose the cap is $20 and the investigation has consumed $4. Lowering the cap to "500" is valid. An amount of "400" equals the consumed cost and doesn't qualify. The replacement works only on a session that currently has a budget.